How can a reviewer tell what a proposed change does to a program's behavior? Samir, a QA analyst at a logistics firm, usually checks out the old version, runs an input, switches to the new version and runs it again. He wants to know whether an automated bug hunter can work the same way.

The `pr_review_crew` recipe in Claude Cookbooks, titled "Unblocking code review with the Claude Agent SDK", sets up its bug hunter like this. There is one bug hunting agent, and it has two copies of the code: the pull request's code and the code from before the pull request. It runs the same input on both.

With both copies available, the agent has a before and an after for each input, much as Samir does by hand. Its findings are not final, because a fresh session must still prove each bug with a failing test.